**Q: My Claude Code task needs one worker doing research and another reviewing, and the next step depends on what they find. Dynamic workflow or something simpler?**

Use subagents. They fit when a task calls for a few specialized workers, such as a researcher and a reviewer, and the lead agent should adapt the plan as results come in. Your case matches on both counts.

A dynamic workflow puts the plan into a JavaScript script whose control flow sequences the agents. It is meant for tasks that outgrow one context window, need verification you can't afford to skip, or will be repeated. At the other end, a single agent is enough when everything fits in one context window and no independent verification is required.